**I'm scripting decisions on requests to raise a spend limit with the Anthropic Python SDK. I typed both outcomes as `SpendLimitIncreaseRequest`. Is that correct?**

It is correct for a denial only. Approving and denying are separate methods on `client.organization.spend_limits.increase_requests`, and their return types differ:

```python
increase_requests = client.organization.spend_limits.increase_requests

approved = increase_requests.approve(first_request_id)
denied = increase_requests.deny(second_request_id)
```

`approve(spend_limit_increase_request_id, **params)` POSTs to /v1/organizations/spend_limit_increase_requests/{spend_limit_increase_request_id}/approve and returns `IncreaseRequestApproveResponse`. `deny(spend_limit_increase_request_id, **params)` POSTs to /v1/organizations/spend_limit_increase_requests/{spend_limit_increase_request_id}/deny and returns `SpendLimitIncreaseRequest`. Change the annotation on the approval branch to `IncreaseRequestApproveResponse`.